**Interview question with a model answer: explain Agent Skills to a product manager**

*Question.* "Our support agent runs on Managed Agents. Each conversation starts with the same long block of escalation guidance. A product manager has heard of Agent Skills and asks what they are and whether they would help. What do you say?"

*A strong answer.* "An Agent Skill is a reusable module, stored on a filesystem, that extends what Claude can do. It packages instructions and metadata, and it can optionally carry resources such as scripts and templates. A supported model such as `claude-sonnet-5-5` uses the Skill automatically when it is relevant.

"Our guidance block is a prompt, meaning a conversation-level instruction. Prompts suit one-off tasks. Escalation rules recur, so they fit a Skill: we write them once, they load on demand, and nobody repeats them conversation after conversation.

"In Managed Agents we have two ways to supply it. We can attach it in the agent's `skills` array, or we can load it from a GitHub repository mounted on the session."

*Follow-up.* "Doesn't the guidance fill the context either way?"

*A strong answer.* "No, because Skills use progressive disclosure, which means loading information in stages as it is needed. A Skill has three types of content with different load times. The first level, metadata, is always present. The other content waits until it is called for."

*What the interviewer listens for*

- The candidate separates one-off instructions from guidance that repeats.
- Scripts and templates are described as optional parts of a Skill.
- Both Managed Agents routes are named.
- Metadata is identified as the single always-loaded level.